**Fields of `BetaManagedAgentsBedrockMemoryStoreListItem`**

`BetaManagedAgentsBedrockMemoryStoreListItem` is the object that describes one memory store in the results of List Memory Stores (Amazon Bedrock), a beta Claude API endpoint. It has eight fields: `type`, `id`, `name`, `created_at`, `updated_at`, `archived_at`, `created_by_me` and `resource_arn`. `type` is always `"memory_store"`, and `name` holds a human-readable name for the store.

```json
{
  "id": "memstore_01Wf3kQ8tZxB2mVr7HcJ4aNd",
  "archived_at": null,
  "created_at": "2026-03-15T10:00:00Z",
  "created_by_me": true,
  "name": "User Preferences",
  "resource_arn": null,
  "type": "memory_store",
  "updated_at": "2026-03-15T10:00:00Z"
}
```